`{"type": "auto"}` is the default value of `tool_choice`, the Claude API parameter for controlling tool use, so a request that leaves the parameter out behaves as if it had sent this:

```json
{"type": "auto"}
```

Under `auto`, Claude decides whether to use the tools that the request defines. The setting offers no guarantee that any tool will be called. An application that depends on a call has to inspect the response, confirm that Claude made one, and retry the request when it did not.